**So if we link billing in ClickHouse Cloud, our Anthropic commitment and credits cover everything, subscription included?**

No, the coverage is narrower than that. Under linked billing (beta), a customer whose Claude Platform organization is billed directly by Anthropic links it in ClickHouse Cloud, and Anthropic bills for the Claude usage there. You have two ways to pay for that usage: draw on an existing Anthropic commitment, or pay as you go. So the commitment part of your assumption holds for Claude usage. Two limits apply, though. Some credits can't be used. And any subscription that ClickHouse Cloud charges is billed separately, apart from what Anthropic bills for Claude.